**Q: I've audited enough spaghetti spreadsheets to be wary. What formula discipline does the initiating-coverage skill ask of Claude when it builds a model?**

Task 2 (Financial Modeling) of the initiating-coverage skill, in Anthropic's anthropics/financial-services repository, lists its formula best practices explicitly. All numbers should flow from assumptions, so that changing one assumption updates the entire model. Circular references, where a formula depends on its own result, are not allowed. Key cells use named ranges. Formulas are to stay simple and auditable, and any complex calculation should carry a comment. These are instructions the skill gives Claude for the Excel workbook, so they also work as a checklist when you review the file it produces.